A replacement for a deleted customer-owned Amazon S3 bucket in Enterprise Frontier Safeguards (EFS, beta) needs a new name. The rule covers a bucket that a workspace has used, and it holds while the bucket's storage destination is listed under **Storage destinations** in the Claude Console. Don't create the bucket again under the same name during that time. Set up a new bucket, named differently, instead.